**Before we agree to the Enterprise Frontier Safeguards terms: will that switch on activity logging for the other teams under our parent, and can we back out of it?**

Neither. When a linked Claude Console organization (one that sits under a Claude Enterprise parent organization) accepts the Enterprise Frontier Safeguards (EFS) and Enterprise Data Controls terms, the Compliance API turns on and begins recording activity for that organization. The change doesn't spread to the parent or to the other organizations under it.

You also can't switch it off yourself afterward. On the Compliance page in the Claude Console (`platform.claude.com/data-controls/compliance`), the **Compliance API** toggle appears locked on. If you need it turned off, ask your Anthropic account team or Anthropic support.